# Worked Example: Calling `find_available_rooms` in the MCP Inspector

A room booking MCP server, built with the MCP Python SDK, lets staff reserve meeting rooms through Claude. Its developer wants to test the `find_available_rooms` tool from the command line of the MCP Inspector, the MCP testing tool.

She begins with a request that staff would really make: a room for six people at 10 a.m. on March 2, 2027. She then writes the inputs Claude would choose for it. `--method tools/call` asks for a tool call, `--tool-name` selects the tool, and each input gets its own `--tool-arg`:

```bash
npx @modelcontextprotocol/inspector --cli python path/to/server.py \
  --method tools/call --tool-name find_available_rooms \
  --tool-arg day=2027-03-02 --tool-arg hour=10 --tool-arg people=6
```

The Inspector prints the server's reply:

```json
{
  "content": [
    {
      "type": "text",
      "text": "{\"available_rooms\":[{\"id\":3,\"name\":\"Room 215\",\"seats\":12}]}"
    }
  ],
  "structuredContent": {
    "available_rooms": [
      {
        "id": 3,
        "name": "Room 215",
        "seats": 12
      }
    ]
  },
  "isError": false
}
```

`"isError": false` tells her that the call worked. Room 215 shows up twice, although only one room was found, because the MCP Python SDK sends the list in two fields. `structuredContent` holds it as JSON, and `content` holds the same JSON as text for apps that read only `content`.

Her next question is whether this result gives Claude what it needs to answer the person who asked. It names an available room and reports 12 seats, which is enough for six people.

The server's other tool, `book_room`, changes data. Before she calls it, she points the server at test data.